**`fromMode` and `senderTaskId` in a peer origin (TypeScript Agent SDK)**

`fromMode` and `senderTaskId` are optional fields in a `peer` origin, which describes a message from another Claude Code agent. `fromMode` gives the sending session's permission class, either `bypass` or `prompting`. Claude Code reads it in the receiving session when applying the inbound controls, and it requires Agent SDK v0.3.234 or later. `senderTaskId` is the sender's agent ID. Claude Code sets it, and it is absent for a cross-session peer, meaning another of your Claude Code sessions.

```typescript
{
  kind: "peer";
  from: string;
  fromMode?: "bypass" | "prompting";
  senderTaskId?: string;
} // excerpt
```